**An error that recommends `/effort high`**

If Claude Code shows an error naming an effort level, pointing to the setting that switched thinking off and suggesting `/effort high`, the session has combined disabled thinking with an effort level that triggers this error. The levels are `xhigh` and `max`. Those three details were added to the message in the 2.1.243 release of August 25, 2026.